Sending suppliers a drawing at a revision that disagrees with the ERP record is the error that one manufacturing skill names as its reason to exist. When the library drawing and the ERP (Oracle NetSuite or Infor M3) show different revisions, work halts, and the halt cannot be overridden in conversation. Commodity and catalogue items that have no drawing do not trigger this stop; the request is built from a specification instead. Both rules belong to `supplier-quote-request`, the supplier RFQ skill in the Claude for Manufacturing plugin (`anthropics/claude-plugins-official`).